Bash sandboxing in Claude Code checks the network connections of Claude's shell commands, and your permission mode determines what happens when a command reaches for a website or server you haven't allowed. A package registry is a typical example of such a destination. In the Manual permission mode, Claude Code asks you by default before the connection is made. In `bypassPermissions` mode, the command can connect without any prompt.